**Why no cite in a cease-and-desist draft is trusted by default**

A fabricated or misquoted citation in a sent assertion letter creates professional responsibility exposure. For that reason, `[CITE:___]` placeholders, cites taken from templates and cites from provided authority all count as unverified until a citator check has been run, and each has to be confirmed as good law on a legal research platform before sending. This rule, and the reasoning behind it, belong to the cease-desist skill in Anthropic's ip-legal plugin, found in the claude-for-legal GitHub repository.